About a minute is how long it can take before Claude's requests to an outside service carry a replacement secret, and tasks already underway switch over as well. For a billing API key, the order is to send the new key, let a few minutes go by, and then revoke the old key at the billing service. These timings describe rotating a Claude Tag Bundle credential's secret with the Claude Tag API, which Claude Enterprise organizations alone can use while it is in beta.